**Acknowledge Work on Claude Platform on AWS**

Acknowledge Work is the beta endpoint that confirms receipt of a work item in a self-hosted environment. On Claude Platform on AWS it is a POST to a regional host, signed with AWS SigV4:

```bash
curl https://aws-external-anthropic.$AWS_REGION.api.aws/v1/environments/$ENVIRONMENT_ID/work/$WORK_ID/ack \
    -X POST \
    -H 'anthropic-version: 2026-10-21' \
    -H 'anthropic-beta: managed-agents-2026-04-01' \
    --aws-sigv4 "aws:amz:$AWS_REGION:aws-external-anthropic" \
    --user "$AWS_ACCESS_KEY_ID:$AWS_SECRET_ACCESS_KEY" \
    -H "x-amz-security-token: $AWS_SESSION_TOKEN" \
    -H "anthropic-workspace-id: $ANTHROPIC_AWS_WORKSPACE_ID"
```

The request includes a session token and a workspace ID as headers. Developers need not send it themselves, since the pre-built environment worker in the SDKs and CLI calls the endpoint automatically.